Booking a meeting, changing availability, sharing a scheduling link, or setting up and editing an Event Type can each be done by talking to Claude, according to a Claude marketplace listing. That listing says these tasks happen "through simple conversations." The plugin that makes this claim is Calendly, whose page carries the tagline "Manage scheduling and access meeting recaps."